**Which customer-owned storage failures can Anthropic's daily check miss so that I need my own test?**

Two cases call for one, and in each you might get neither `external_storage.failed` nor `external_storage.recovered` from organization webhooks (beta, Claude API).

First, only the IAM roles for Transcripts and Safety Cases fail. The daily check can pass regardless, and `status.healthy` might not change. Watch for those objects in your bucket.

Second, the check reaches no result. `status.healthy` keeps its old value, and the sign is that `status.last_checked_at` stops moving. A removed or changed IAM role can cause this, so inspect the roles that give Anthropic access.

Both status fields come from `GET /v1/organizations/external_storage/{external_storage_id}`, sent with the `anthropic-beta: efs-2026-10-01` header.